A new search filter is written, and Mei, a solo developer running a recipe site, has no colleague to look it over. Phase 6, Quality Review, of the `/feature-dev` command in the Feature Development Plugin (anthropics/claude-plugins-official) aims to ensure that code is simple, DRY, elegant, easy to read and functionally correct.

Claude is told to launch 3 code-reviewer agents in parallel. One focuses on simplicity/DRY/elegance, one on bugs/functional correctness, and one on project conventions/abstractions. Claude then consolidates their findings and identifies the highest-severity issues that it recommends fixing. It presents the findings and asks what the user wants to do: fix now, fix later, or proceed as-is. Issues are addressed according to Mei's decision.